A 40-page master services agreement (MSA) may use the word "confidential" throughout and still not be a non-disclosure agreement, so keywords in the body are unreliable on their own for classifying a contract. Titles are the routing signal instead. In Anthropic's Commercial Counsel plugin, Claude is instructed to pull out the main title plus all exhibit, schedule, addendum and attachment titles before reading any body text. This titles-first rule belongs to the `/commercial-legal:review` skill.